Seating charts from a wedding-planning tool on Claude Sonnet 4.6 scored better in the team's tests before the fixed reasoning allowance was dropped. The on-call developer needs the precise edit that puts it back.

The Python request currently uses adaptive thinking, in which effort controls depth:

```python
thinking={"type": "adaptive"},
output_config={"effort": "high"},
```

Rolling back means restoring the earlier extended thinking request, with a fixed budget in `budget_tokens`:

```python
client = anthropic.Anthropic()

response = client.messages.create(
    model="claude-sonnet-4-6",
    max_tokens=16000,
    thinking={"type": "enabled", "budget_tokens": 10000},
    messages=[{"role": "user", "content": prompt}],
)
```

The developer should apply this between turns and expect the next request to miss the prompt cache. The same pattern holds on Claude Opus 4.6. On both models extended thinking is deprecated though working, and the edit is unavailable on Claude 4.7 and later models, which answer `"enabled"` with a 400 error.